Henrik manages the help desk for a language-learning app. His team has just solved, for the fifth time this month, the same problem with lessons that won't download. The fix sits in closed tickets that other customers never see, so new people keep writing in about it.

The Customer Support plugin for Claude can turn resolved issues into knowledge base articles, with the aim of reducing future ticket volume. A knowledge base is a collection of help articles, and a customer who finds the fix there has less reason to open a ticket. The plugin's `/kb-article` command creates this self-service content from resolved cases. Henrik takes one of the solved download cases and runs `/kb-article` on it to get an article for his knowledge base.